**Opening a Claude Code plugin's settings dialog on demand**

A user who wants to fill in a plugin's `userConfig` options, the values that its manifest asks for, doesn't have to wait for an install or enable step to trigger the dialog. Claude Code brings it up whenever the user asks, given the plugin's name and the marketplace it came from, joined by `@`. The session command that does this is `/plugin configure`:

```text
/plugin configure <plugin>@<marketplace>
```